The secretary of a housing cooperative writes up board minutes every month. A general recap is not enough for him: members want to see the words someone actually used, the decisions the board reached, and where each item came from. He wonders whether anything in the Claude marketplace brings meetings in at that level.

The listing for the Tactiq plugin describes what it brings into Claude in one line: "Your meetings in Claude: transcripts, summaries, quotes and decisions, with sources." By that description, a user gets four kinds of material, namely transcripts, summaries, quotes and decisions, and the listing says they come with sources. Quotes and decisions match what his members ask for, and the sources address their question of where an item came from. Tactiq covers meetings held on Google Meet, Zoom and Microsoft Teams, and it is added through the "Add to Claude" button on its marketplace page.